Marisol, a backend engineer, used to begin every coding session by pasting her branch name, a list of modified files and her last few commit messages into the chat, so that Claude would know where the repository stood. In Claude Code that habit is unnecessary, because two pieces of git context reach Claude by default.

The first is a set of built-in instructions on writing commits and pull requests, which sits in the Bash tool's description. The second is a git status snapshot that Claude Code reads when a conversation starts. It holds the current branch, the main branch, her git `user.name` value, the output of `git status` and recent commits.

Both are governed by the `includeGitInstructions` setting, which defaults to `true`. Cloud sessions never carry the snapshot, and replacing the system prompt in a `-p` run or the Agent SDK also drops it.